**Q: Since a deal-team-summary brief is only a summary, I figured it's safe to circulate to the wider business teams. Any problem with that?**

There can be. The brief template in the deal-team-summary skill, part of the corporate-legal plugin in Anthropic's anthropics/claude-for-legal repository, opens with a work-product header and then this warning:

> This brief aggregates privileged diligence findings and inherits the sources' privilege and confidentiality status. Distribution beyond the privilege circle (including to broader business teams) can waive privilege — confirm the distribution list matches the privilege circle before sending.

The template therefore treats the summary as carrying the same privilege and confidentiality status as the underlying findings, and it names broader business teams as a risk. Check the distribution list against the privilege circle before the brief goes out.